**Q: `WebFetch` vs `WebSearch` in Claude Code: same thing? Also, which tool makes new files?**

They are two different built-in tools. `WebFetch` retrieves content from a specified URL, so it applies when the address is already known. `WebSearch` performs web searches. Their permission rules differ too: `WebFetch` takes a domain, as in `WebFetch(domain:example.com)`, while `WebSearch` has no specifier and is allowed or denied as a whole.

New files come from the `Write` tool. Keep in mind that `Write` both creates files and overwrites existing ones. For a targeted change to a specific file, Claude Code has a separate tool named `Edit`.